An organization has been banned, and Omar, who runs IT for its parent company, wants to know whether anyone there has already asked Anthropic to reconsider. Emailing each department head has produced contradictory replies.

He can check the Claude API's compliance activity feed, which lists activities for the authenticated tenant: the caller's parent organization or, for an organization with no parent, the organization itself. The activity `org_ban_appeal_submitted` (the `OrgBanAppealSubmitted` object) records that a member asked Anthropic to review a ban on the organization.

```
GET /v1/compliance/activities?activity_types[]=org_ban_appeal_submitted
```

The record includes `actor`, plus the optional fields `id`, `created_at`, `organization_id` and `organization_uuid`. It marks the request for review and has no field for the result. Before concluding that nobody appealed, Omar should page until `has_more` is `false`, because a page can hold fewer than `limit` activities while more remain.